**C# question: no credential in code, everything comes from the environment. What's the search order for the Anthropic client, and when would a bad value surface?**

The C# SDK v13 takes the first match among `ANTHROPIC_API_KEY`, `ANTHROPIC_AUTH_TOKEN`, `ANTHROPIC_PROFILE`, the workload identity federation variables and, last, the active profile on disk. If the first two are both set, the key is used and a warning goes to stderr once. An empty key or token variable counts as unset.

As for timing, the search happens when the client is first used. An `ANTHROPIC_PROFILE` naming a profile that doesn't exist therefore throws from the first request instead of the constructor, so move any handling for that error to the request.